A `[PROVISIONAL]` tag on the reviewer note and on each finding block signals that an infringement triage was run on default assumptions. Those assumptions are US jurisdiction, a lawyer role, a middle risk appetite and no playbook, so Claude does the full analysis instead of checking against a position list. A closing message points the user to `/ip-legal:cold-start-interview` for output calibrated to their own playbook, jurisdiction and risk appetite. This is provisional mode, triggered by the word "provisional" in the `infringement-triage` skill of Anthropic's claude-for-legal ip-legal plugin.